**Snowflake coding assistant for pipelines: what's it called, what does it do?**

It's called Snowflake CoCo. CoCo is a coding assistant powered by Claude, and Snowflake's listing on the Claude Marketplace presents it under "AI-assisted development." You use it to write, debug and deploy data pipelines and applications. The listing describes CoCo as "schema-aware" and says it is built for a customer's own Snowflake environment. CoCo is one of three Claude-powered Snowflake products named in the listing; the other two are Snowflake CoWork, for natural language analytics, and Cortex Agents, for automating multi-step data workflows.